**Q: A colleague told me Phase 3 can include uncontrolled trials. Does the definition in the anthropics/healthcare protocol template back that up?**

It does. The clinical trial protocol template in Anthropic's anthropics/healthcare repository quotes 21 CFR 312.21, which says "Phase 3 studies are expanded controlled and uncontrolled trials." According to the quoted regulation, they are performed after preliminary evidence suggesting the drug's effectiveness has been obtained. Their purpose is to gather the additional information about effectiveness and safety needed to evaluate the drug's overall benefit-risk relationship and to provide an adequate basis for physician labeling. Phase 3 studies usually include from several hundred to several thousand subjects.